Nine charts, eight charts, six charts and two charts: that is how the chart work for an initiating-coverage report divides by input. Company research (the Task 1 document) feeds the nine, a complete six-tab financial model (Task 2) feeds the eight, valuation tabs added to that model (Task 3) feed the six, and external data access feeds the last two. These four requirements belong to Chart Generation, the fourth task of the initiating-coverage skill in the equity-research plugin of anthropics/financial-services.